**`image_index` in the Claude Cookbook zoom tool**

`image_index` is an optional integer parameter of the `zoom` tool in the Claude Cookbook's Python recipe. It selects which image to crop and magnify when a conversation holds several: 0 is the first, 1 is the second, and so on, with 0 as the default. The recipe's helper `ask_with_zoom_tool()`, which sends images and a question to Claude with the tool available, accepts a list for this case.

```python
@beta_tool
def zoom(x1: int, y1: int, x2: int, y2: int, image_index: int = 0) -> list:
    ...

ask_with_zoom_tool([chart_image, other_chart], "Which of the two charts has more categories?")
```